**Does waiting come through as some new `stop_reason` that my tool loop has to branch on?**

No. With async tools on the Claude API, Claude calls the wait tool like any tool that your application runs. The `stop_reason` is `tool_use`, and the response has a block such as:

```json
{ "type": "tool_use", "id": "toolu_02", "name": "wait", "input": { "timeout_seconds": 120 } }
```

Answer it with an ordinary `tool_result` in the next `user` message. That answer can't be a running result (`"status": "running"`). Late results, the later output of calls that went async, belong in the same message:

```json
{
  "role": "user",
  "content": [
    { "type": "tool_result", "tool_use_id": "toolu_02", "content": "A result arrived." },
    {
      "type": "tool_result",
      "tool_use_id": "toolu_01",
      "content": "227 passed, 1 failed: test_login"
    }
  ]
}
```